**Which credential should a workspace administration script use?**

The Claude Platform Admin API manages workspaces (the divisions of an organization that separate API usage) and their members. Its workspace endpoints require an organization-level credential. Work through these questions to choose one.

*Are you on Claude Platform on AWS or Claude Models on Google Cloud (Anthropic managed)?* If so, send the workspace management calls to that platform's base URL and authenticate with that platform's credentials. The remaining questions concern the Claude API directly.

*Do you have a Console Admin API key?* It is accepted. Place it in `ANTHROPIC_API_KEY`, and a Python script can create a workspace immediately:

```python
import anthropic

client = anthropic.Anthropic()
workspace = client.organization.workspaces.create(name="Production")
print(workspace.id, workspace.name)
```

*Do you have an access token with the `org:admin` scope?* That is accepted too. It belongs in `ANTHROPIC_AUTH_TOKEN`, and `ANTHROPIC_API_KEY` has to be unset beforehand. If both variables hold values, the Anthropic SDK and the `ant` CLI pick the API key, and the token is not the credential sent.

*Do you have a personal key or service account key?* Look at its scope. One scoped to the organization can call these endpoints, and it acts with the permissions of the user or service account behind it. What it can do therefore depends on that identity.

*Is your only key scoped to a single workspace?* It will not work for Admin API workspace calls. This rules out workspace keys and any other key tied to one workspace, so get one of the three credentials above.